An auction house's lot-description tool lives on a single Unix machine with no cluster anywhere. Every example its developer has seen spells the Idira identity with a namespace and a service account, and the machine has neither.

Unix hosts use a different pattern. In Idira Secure Workload Access (SWA), a node group's template determines the SPIFFE ID, the workload name that a Claude Workload Identity Federation (WIF) rule matches. The default template for Unix hosts is:

```text
spiffe://<trust-domain>/<node-group>/workload/<identifier>
```

The developer fills in the trust domain, node group and identifier. If spiffe-helper is fetching the token, the values are those for where spiffe-helper runs, because SWA identifies the helper.

That pattern is only the default. If the auction house's SPIFFE IDs use a custom template, or include a pod or container name, they are special cases to check before following the standard WIF setup for the Claude API.